Section 6 of the GNU GPL v3.0 ends with a format rule for the Corresponding Source conveyed and the Installation Information provided under it. The first is the source code needed to generate, install, run and modify the work, and the second is what is required to install and execute modified versions in a User Product. Both must be in a format that is publicly documented, with an implementation available to the public in source code form, and must require no special password or key for unpacking, reading or copying. The anthropics/skills repository reproduces the license for FFmpeg 7.0.2.